Repairing an invalid Search Analytics API request for Google Search Console is the listed purpose of one skill in the Claude marketplace. To that end it validates the filter operators, the grouping of dimensions, search appearance, branded classification and the compatibility of advanced search scope. The skill is part of the plugin GSC (Search Console) Optimizer - Automations.app and is named `gsc-api-filter-compatibility`.